**Work that must survive the end of `claude -p`**

A long job started in the background from a Claude Code hook can be cut off when a non-interactive `claude -p` run finishes. Launching the job from the hook as a fully detached process lets it continue past that point. Results, too, reach Claude only as long as the session is running. Both rules describe async hooks (`"async": true` command hooks), which are killed if still active when the `claude -p` session ends.